# Troubleshooting: Claude miscounts objects in a clear photo

**Symptom.** You send Claude a sharp image with a short question, and the number in the reply is wrong. Claude Academy's course on Claude with Google Cloud's Vertex AI illustrates this with a photo of 12 marbles: the prompt "How many marbles are in this image?" might come back with 13.

**Cause.** The prompt is the likely problem. Simple prompts often give poor results with Claude's vision capabilities, even when the picture itself is clear.

**Fix.** Treat the image task the way you would treat a hard text task. The prompt engineering techniques that work for text improve image accuracy dramatically:

- Give detailed guidelines and analysis steps.
- Include one-shot or multi-shot examples, meaning one or several solved cases placed before the real question.
- Break a complex task into smaller steps.

For counting, replace the bare question with a methodology that has Claude count once and then check the result another way:

```
Analyze this image of marbles and determine the exact count using this methodology:
1. Begin by identifying each unique marble one at a time. Assign each a number as you identify it.
2. Verify your result by counting with a different method. Start from the bottom-left corner and work row by row, from left to right.

What is the exact, verified number of marbles in this image?
```

The first pass numbers every marble individually, and the second pass sweeps the photo by rows. In the course's demonstration, this prompt produced the correct reply, "I count 12 marbles in this image".